# The life of a credential in the MCP Inspector

The MCP Inspector puts acquired OAuth tokens and client secrets in a secret store: the OS keychain, a file, or memory. Per-server `oauth` fields in the catalog govern how those credentials are obtained and ended.

**Registration.** The client declares the `refresh_token` grant when it registers, unless `oauth.requestRefreshToken` is changed from `true` to `false`.

**Enterprise connections.** With `oauth.enterpriseManaged` set to `true`, the Inspector uses the enterprise identity provider (EMA) rather than standard OAuth. Only in this mode do two further fields apply. `oauth.expectedIssuer` ties the client credentials to one resource authorization server. `oauth.clientPrivateKey`, a PKCS#8 PEM or private JWK held in the secret store, authenticates the client there with `private_key_jwt`.

**Refresh.** A refresh-token request omits `scope` by default; `oauth.scopeOnRefresh` set to `true` includes it.

**Relocation.** Stored secrets can change home. If a machine was using the file store and then gains libsecret or a running Secret Service, the next start picks the keychain and transfers the file's entries, keeping any value the keychain already had. Deletion of the file waits until all entries are accounted for, and an undecryptable file stays in place. `MCP_INSPECTOR_SECRET_STORE=keyring` starts the same transfer. Selecting `file` or `memory` does not reverse it, because neither copies anything from the keychain.

**Clearing.** Clearing a server's OAuth state also revokes the grant at the authorization server, following RFC 7009. Set `oauth.revokeOnClear` to `false` to clear without revoking.

`oauth.requestRefreshToken`, `oauth.scopeOnRefresh` and `oauth.revokeOnClear` each appear in the saved catalog only when they differ from their defaults.